# Before you ship: a checklist for agents that start workflow runs

Use this list for any Claude Managed Agents (beta) agent whose `multiagent` block is the `multiagent_20261001` type with `workflows` enabled. A workflow is a program the agent writes to run many agents in phases, and a workflow run is one background execution of it. The type is not available on Amazon Bedrock.

1. **Does the `system` prompt name the trigger?** The agent starts a run when its prompt says the task calls for one. A good pattern gives both sides: a contract reviewer is told to start a run that reads in parallel and combines findings for more than a few contracts, and to handle one or two itself.

2. **Is there a session budget?** Each agent in a run consumes tokens, so workflows add cost. The amount is expressed in cents: "500" is $5, not $500.

3. **Are locked-down lists populated?** Setting `inline_agents: {"type": "disabled"}` under `workflows` limits runs to `workflows.predefined_agents`, and the same setting under `subagents` limits delegation to the roster in `subagents.predefined_agents`. In both cases an empty matching list causes a 400, so confirm that it holds at least one agent.

4. **Can you see the work?** The two mechanisms are observed differently. Every roster agent works in its own session thread, which you can list and stream. For a run, you follow its phases, and you can read each of its threads.